**Questions and answers for a team upgrading Claude Code from 1.0.25 to 1.0.45**

*Did any keyboard shortcuts change along the way?*
Prompt input undo, which reverses edits to the text being typed, went through three keys. It was introduced in 1.0.33 (June 24, 2025) on Ctrl+Z and the vim `u` command. Version 1.0.44 (July 7, 2025) moved it to Ctrl+U, and 1.0.45 (July 10, 2025) moved it to Ctrl+_. Ctrl+Z took on a different job in 1.0.44: it suspended Claude Code, with `fg` as the command to resume.

*What new automation feature fell in this range?*
Hooks, which are commands tied to events in a session, were released in 1.0.38 (June 30, 2025). Version 1.0.41 (July 3, 2025) refined them in three ways. Stop hook triggering was divided into `Stop` and `SubagentStop`, each command could take an optional timeout, and the hook input gained `hook_event_name`.

*What changed for our OpenTelemetry dashboards?*
Two releases added data to Claude Code's OpenTelemetry logging. Version 1.0.28 (June 24, 2025) contributed the attributes `terminal.type` and `language`, and 1.0.39 (July 3, 2025) contributed an Active Time metric. The increase of the default interval from 1s to 5s happened earlier, in 1.0.8 (June 2, 2025), so a team on 1.0.25 was already past it.

*Was anything done about images that hit size limits?*
Yes. Version 1.0.28 started resizing images ahead of upload in order to prevent API size limit errors.

*How do we confirm the upgrade?*
Run `claude --version` on each machine.